A greeting card generator offers customers a "wildness" slider, and the developer maps its position onto the randomness settings sent with each Claude API request. Once the product moves to Claude Sonnet 5 (`claude-sonnet-5`), dragging the slider produces a 400 error and no verse.

The slider is changing sampling parameters, and Claude Sonnet 5 rejects non-default values for them. Three parameters fall under the rule: `temperature`, `top_p` and `top_k`. Setting any one of them to something other than its default makes the request return a 400 error, and this is one of the behavior changes to handle when migrating to the model.

To get requests working again, the developer stops overriding those three parameters for `claude-sonnet-5`. Helper functions and configuration files deserve a search too, since a custom `top_p` or `top_k` added there triggers the same failure as the slider's `temperature`.